**A colleague mentioned Claude Mythos 5.2. Is that a more powerful tier above Claude Fable 5.2, and how would we get it?**

It isn't a higher tier. Claude Mythos 5.2 has the same capabilities as Claude Fable 5.2, and the two share specifications and pricing, including $8 per million input tokens and $40 per million output tokens. What differs is who can use it: Claude Mythos 5.2 is restricted to organizations that have been verified through one of Anthropic's verification programs. The Cyber Verification Program is one example.

There are two ways to ask for access. Your organization can apply to whichever verification program covers its use case, or it can reach out to its account team.